The seed lists in the S&P Global funding-digest skill's `sector-seeds.md`, which supply starter companies by sector, skew toward US-based companies. When a request filters by geography, such as Europe or Asia, the competitor expansion step with `get_competitors_from_identifiers` becomes especially important. The lists also leave some niche sub-sectors uncovered, and in those cases Claude is told to ask the user for 2–3 example companies to use as seeds.